A Claude turn can be over while tool work is still in progress. This happens in the Messages API with async tools: the application answers a call with `status: "running"`, and Claude may return `stop_reason: "end_turn"` before that call completes. The outstanding result should be sent when it becomes available. The "Please continue" user message, a last resort for other empty responses, is not to be used for an empty reply while such a call is running.